**Where a new MCP interaction shape gets defined**

Any core feature of the Model Context Protocol (MCP), revision 2026-07-28, is constructed from Request and Response, Multi Round-Trip Requests, or Subscribe and Notify exchanges. Should a protocol revision introduce another way of composing JSON-RPC messages, its definition goes in the same place as those three. That place is the overview page of the specification that covers message patterns.